**What Enterprise Frontier Safeguards covers on Claude Platform on AWS**

Enterprise Frontier Safeguards (EFS) is a beta feature whose unit of control is the workspace. Once EFS is on for a workspace, every request to every model in that workspace falls under it. An organization that wants EFS on only part of its traffic therefore splits that traffic across separate workspaces. The Default Workspace can't use EFS at all.

On Claude Platform on AWS, the setup happens in the Claude Console, which you open from the AWS Console. It proceeds in three parts:

1. Add cloud resources, meaning your storage buckets and encryption keys.
2. Turn on EFS for a workspace.
3. Check your setup.

Planning belongs ahead of all three, because some of the choices can't be undone.

Access comes at the level of the organization, and it is separate from activation. Getting access to EFS turns on the Compliance API for the organization, yet it leaves EFS off in every workspace until someone turns it on there. The organization also can't withdraw its own access. Removal goes through its Anthropic account team.

For the workspace itself, create a new one, even if your organization already has several. Anthropic recommends setting the new workspace's **AWS region** to `us-east-2`, which avoids network transfer costs. That value is a recommendation and not a requirement, but whichever region you pick stays fixed, since it can't be changed later.